**Q: The single-agent-loop-kit support-desk example ships two evals. My read is that the routing one loses its value as I consolidate subagents. True?**

Yes. The file `evals/routing_accuracy.jsonl` is the older eval, and it grades which subagent was picked first. The example's answer key in anthropics/single-agent-loop-kit says that this measure stops meaning anything once subagents fold.

The one to carry forward is `evals/golden.jsonl`. It grades task completion end to end, across nineteen tasks scored on what the agent did and what it told the customer, and the key says it should be reused as the main metric. Recognizing that there are two evals with these different roles is one of the things an audit of the example should do.